Data stored in the earlier version of Claude Security, which was retired on November 23, 2026, will be deleted starting January 21, 2027. The deletion covers projects, findings and scan history. Backups and scan session records may be kept longer, and projects already in the new experience aren't affected. If a project wasn't moved and its findings are still needed, contact the account team or Support by January 12, 2027. Claude Security is in beta on Enterprise plans.